**We trim old turns from `messages` to keep conversations short. What do we have to preserve when using async tools on the Claude API?**

It depends on whether the call has ended.

While a call is running, keep the call itself (Claude's `tool_use` block) and every result you have sent for it, including the first running result and each later one.

After the call has ended, the requirement is narrower. Keep the call and its first result for as long as `messages` still contain a later result of that call. For example, if a trim leaves the final test output for `toolu_01` in the history, the `toolu_01` call and its original `"status": "running"` result need to remain as well.